**Relatedness of an adverse event: what other causes must be weighed, per the clinical-trial-protocol skill's template?**

The NIH/FDA protocol template in Anthropic's clinical-trial-protocol skill says the evaluation must consider other etiologies, meaning other possible causes. The ones it lists are the natural history of the underlying disease, concurrent illness, concomitant therapy, study-related procedures, accidents and other external factors. Looking at these alternatives does not clear the drug, biologic or device being studied from the outset, since the template also states: "In a clinical trial, the study intervention must always be suspect."